**Rescaling logic must track the model's image limits**

Coordinate rescaling is application code that adjusts point or bounding-box coordinates according to a model's per-image limits. With Claude Sonnet 5.6, the right inputs are 2,576 pixels on the long edge and 4,784 visual tokens. The figures for Claude Sonnet 4.6, Claude Sonnet 4.5, Claude Sonnet 4 and Claude Haiku 4.5 were 1,568 pixels and 1,568 visual tokens. Leaving those lower figures in place can yield incorrect coordinates, and no error reports the mistake.